**`NewThread` and `thread`: helper constructors in Go, Java, PHP and Ruby**

`NewThread` in Go and `thread` in Java, PHP and Ruby create the SDK helper for message threads, a beta Messages API feature that keeps a Claude conversation on the server so later requests send only new messages. Each needs the listed release or a later one.

| SDK | Release | Call |
| --- | --- | --- |
| Go | v2.2.0 | `client.Beta.Messages.NewThread(anthropic.BetaMessageThreadCreateParams{...})` |
| Java | 3.2.0 | `client.beta().messages().thread(ThreadCreateParams.builder()...build())` |
| PHP | 1.2.0 | `$client->beta->messages->thread(...)` |
| Ruby | 2.2.0 | `client.beta.messages.thread(...)` |